`egress.clusterCIDRs` lists addresses that sandboxes must not reach in a Kubernetes install of self-hosted Claude Managed Agents. The documented install opens the public internet to sandboxes, and a cluster's API endpoint usually has a public address, so that address goes in this list when you install the sandboxes chart. On Google Kubernetes Engine (GKE), print it with `gcloud container clusters describe my-cluster --format 'value(endpoint)'`, substituting your cluster's name.

```yaml
egress:
  clusterCIDRs:
    - 203.0.113.10/32   # the cluster's API endpoint
```